Kwame, a site reliability engineer, is debugging inside a Claude Code session on his company's hardware. He piped a saved credential into the runner's decoder, yet the output described the current session instead of the one he saved.

The input order explains it. In Claude Code self-hosted environments, which are in public beta on Team and Enterprise plans, the `self-hosted-runner decode-token` subcommand looks for the session token in three places, in this order:

1. A positional argument.
2. The `CLAUDE_CODE_SESSION_ACCESS_TOKEN` environment variable.
3. Piped stdin.

Every session has that variable set, so it came ahead of his pipe. Passing the saved token as a positional argument puts it first:

```bash
"$CLAUDE_RUNNER_CLAUDE_BIN" self-hosted-runner decode-token "$SAVED_TOKEN"
```

Here `SAVED_TOKEN` is his own shell variable, and `CLAUDE_RUNNER_CLAUDE_BIN` is the runner binary's path that wrapper scripts receive. With no argument, a wrapper decodes its own session's token.